**The three steps of a manual sandbox stop (self-hosted Claude Managed Agents)**

The manual sandbox stop starts once the session's own agent is paused, and it has three steps:

1. Stop the sandbox, using the session's ID in the command.
2. Force-stop the session's work item, which is its entry in the environment's queue.
3. Revoke and replace each credential that the sandbox could read.

If the command in step 1 matches nothing, check the session ID and the Docker host or namespace. On Kubernetes, also stop any pod of the session that shows `Terminating`.